Step 3 of the `restock` skill in Anthropic's Small Business plugin splits record-keeping between two skills. `inventory-planner` keeps the approved purchase order (PO) itself, with vendor, line items, quantities, prices and expected date. `ap-processor` is handed the vendor, the PO number, the total, the expected date, and the account, class and job the spend belongs to. From these it produces a coded memo filed against the vendor, so the later bill's price and quantity can be checked against what was approved.